An intern at a water-utility contractor committed the meter-reading service's token to a public code repository. Claude uses that token from Slack through a Claude Tag Bundle, which holds credentials for outside services. The developer's first instinct is to remove it from the Bundle and move on, but that covers only half of the problem.

A leaked secret needs two steps. First, delete the credential with the Claude Tag API, which is in beta for Claude Enterprise organizations only. The access that it gave Claude ends within about a minute. A read-only credential is deleted in claude.ai instead. Second, revoke the token at the meter-reading service, because the secret still works there after the credential is gone from the Bundle. The deletion can't be undone, and adding the credential again takes your own copy of a secret.